**Q: I'm fairly new to the Claude API beta, so let me check my reading. When I get `resumption_token_required`, that means I can't continue the response without a token while `resumption` is turned on, correct? And what if the response never gave me one?**

Your reading is correct. In the beta Messages API, `resumption_token_required` is an HTTP 400 error meaning that, with `resumption` enabled, only a token can continue this response. The normal fix is to send the token from the paused response.

If that response has no token, two options remain: start a new turn, or disable `resumption`. The error's `details` object is `BetaResumptionTokenRequiredErrorDetails`, which contains `error_code: "resumption_token_required"`.